**Q: We're about to launch a new site and need the structure and SEO worked out page by page. What does the SearchAtlas Toolkit offer for that stage?**

The command for this is `/launch-website`, part of the SearchAtlas Toolkit plugin on the Claude marketplace. It plans a complete new-site launch in three parts: the site architecture, SEO (search engine optimization) briefs for each page, and tracking setup. Each per-page brief covers keywords, metadata, schemas and FAQs. The plan is grounded in live data from the SearchAtlas MCP (Model Context Protocol) server. Generating a marketing website is handled by a different command in the plugin, `/build-website`, which uses SearchAtlas Website Studio.